**Getting a tax packet in Notion, Canva or a file**

An owner who wants a quarterly estimate or 1099 package somewhere other than an HTML page can store a preference of docx, md, notion or canva. Files arrive as DOCX or markdown. Notion pages go through the connector to a named destination without overwriting anything. Canva Docs go through the Canva connector as a fresh, date-named design on every run, with lists replacing tables. A missing Notion or Canva connection means the owner gets the HTML visual artifact instead, along with a statement of the reason. These rules belong to tax-season-organizer in Anthropic's small-business plugin.